**Q: I asked Claude Code's `/claude-api` skill to build an agent and it used Managed Agents. I expected to run the agent loop on my own. Is that no longer possible?**

It is still possible. Claude Code 2.1.326 (November 16, 2026) changed the `/claude-api` skill to build agents on Managed Agents by default, which explains the result you got. The default came with an exception: it applies unless you want to host the agent loop yourself. Since that is what you want, say so in your request when you use the skill. If you have no wish to host the loop, expect `/claude-api` to build the agent on Managed Agents.